**`CLAUDE_CODE_DISABLE_POWERSHELL_CMD_RM_DENY` in Claude Code**

`CLAUDE_CODE_DISABLE_POWERSHELL_CMD_RM_DENY`, set to `1`, switches off a safety check in Claude Code's PowerShell tool. That check denies four `cmd` built-ins, `rd`, `rmdir`, `del` and `erase`, when they target a system path such as a drive root or your home directory. The variable needs Claude Code v2.1.283 or later. Placing it in a settings file's `env` block does nothing, because Claude Code ignores it there, so set it in the shell:

```powershell
$env:CLAUDE_CODE_DISABLE_POWERSHELL_CMD_RM_DENY = "1"
claude
```